In a Ruby console app for writing interactive fiction, players stare at a blank screen until Claude's whole passage is finished. The author wants to react to the response while it is arriving, and first wants to see what kinds of pieces come through.

The Anthropic Ruby SDK supports streaming responses from the Claude API over Server-Sent Events (SSE), in which the response is delivered as a series of events. Calling `anthropic.messages.stream` in place of `anthropic.messages.create` returns a stream, and `each` iterates over its events:

```ruby
anthropic = Anthropic::Client.new
stream = anthropic.messages.stream(
  max_tokens: 1024,
  messages: [{role: "user", content: "Open a story set in a lighthouse."}],
  model: Anthropic::Model::CLAUDE_OPUS_5_6
)

stream.each do |message|
  puts(message.type)
end
```

The call takes `max_tokens`, `messages` and `model`. Printing `message.type` shows the author the type of each event in turn.